**Glossary: terms around a paused agent in self-hosted Claude Managed Agents**

**Access.** Self-hosted Claude Managed Agents is available once access is granted. Ask the Anthropic account team for it, or check whether a Claude Console organization you belong to already has it.

**Pause.** An emergency stop for one agent on the self-hosted server. It interrupts sessions that are running and keeps new work out until the agent is unpaused. It is the tool for a case such as a dependency-update agent that has started deleting files.

**Compromised sandbox.** Something a pause can't stop. The operator may need to stop that sandbox directly.

**`agent_paused`.** The value of `error.details.error_code` in the `400` error that clients get during a pause when they create a session, send a message or confirm a tool call.

**Tool result.** An input the server keeps accepting for a paused agent, with one exception: a request that also includes an interrupt.

**Coordinator.** An agent that lists other agents as subagents. If one of those subagents is paused, new sessions of the coordinator receive the same `400` with `agent_paused`.

**Session `status`** (`Status` in C# and Go). During a pause, every session of the agent that hasn't ended returns this field as an object like the agent's own status, not as a string. Code that reads it through the C#, Java, PHP, Ruby or Rust SDK can hit an error. This Python SDK loop, which uses the beta namespace, reads it safely, although only an administrator sees every session in the list:

```python
client = Anthropic()
agent = client.beta.agents.retrieve("agent_local_011CYm1BLqPXpQRk5khsSXrs")

for session in client.beta.sessions.list(agent_id=agent.id, include_archived=True):
    print(session.id, session.environment_id, session.status)
```